Tobias is chasing a flaky test in a game engine. He worries that if a second model suggests a wrong fix, Claude Code will apply it blindly and break a config file that he knows is correct.

His session uses the advisor tool, a deprecated Claude Code feature in which the main model consults a second, typically stronger model mid-task. Tobias runs Sonnet 5.5 as the main model with `claude-opus-5-5` advising. Sonnet 5.5, like other supported main models, generally follows the advisor's guidance, but not unconditionally. It adapts when its own evidence contradicts a specific claim. If a recommended step fails when tried, or the contents of a file contradict the advice, Claude surfaces the conflict instead of pressing on with the recommendation.

To compare the advice with what Claude did, Tobias can press `Ctrl+O` when the `Advising` line reports a review with readable guidance.